**Race condition question. My test job completed while I was still waiting on an HTTP response from Claude. Where does that result go?**

Hold it until the response comes back. With async tools on the Messages API, where you answer a slow call with `status: "running"` and deliver the outcome later, a result that becomes ready while a request is in flight belongs in the message after the response to that request. In practice, your application stores the finished output, lets the current request complete, and adds the late `tool_result` block, with the original call's `tool_use_id`, to the next `user` message. If that response contains tool calls, the late result goes in the message that answers them. This order also satisfies the rule that two results for one call need a response from Claude between them.